Staff at a marketing agency keep asking for new tools to be hooked up to Claude, and the operations manager, Inés, wants to see what has been requested and by whom before she decides anything.

In the Claude API's beta Organization reference, these asks are Connector Requests, and three `GET` calls expose them:

```
GET /v1/organizations/connector_requests
GET /v1/organizations/connector_requests/{directory_connector_id}
GET /v1/organizations/connector_requests/{directory_connector_id}/requesters
```

The list call returns the organization's Connector Requests, most recently requested first. Adding a `directory_connector_id` retrieves the request for that one directory connector. Appending `/requesters` shows the members who asked for it, newest first, with one entry per request. Inés uses that last call to see which colleagues want a given connector.